**Q: What exact JSON should my Claude Code hook print to refuse a push to main and explain why?**

Use a PreToolUse hook, the one that fires before a tool call. When it detects the push, have it print JSON of this shape and exit zero:

```json
{
  "hookSpecificOutput": {
    "hookEventName": "PreToolUse",
    "permissionDecision": "deny",
    "permissionDecisionReason": "Don't push to main. Open a pull request instead."
  }
}
```

All three fields are nested inside `hookSpecificOutput`. `hookEventName` identifies the event as PreToolUse, `permissionDecision` set to `deny` stops the call before it runs, and `permissionDecisionReason` holds your explanation. Writing the reason as the action to take instead, as this one does with the pull request, states both the rule and the alternative.